**The live-memory exemption from version expiry**

The live-memory exemption is the part of the retention policy for Claude Managed Agents memory stores (beta) that always keeps the recent versions of an existing memory, no matter how long ago they were written. Other memory versions, the immutable `memver_...` snapshots of each change, are kept for 30 days and might then be deleted. The practical effect shows up on memories that seldom change: their recent versions can be well past 30 days old and still be available. This extended history is possible, not promised, so export versions through the API for longer preservation.